# Worked example: four search hits become one answer

The knowledge-synthesis skill of Anthropic's enterprise-search plugin, which describes itself as "the last mile of enterprise search," illustrates its goal with an API decision. Labels such as ~~chat and ~~email are the plugin's placeholders for types of connected tools. The raw results are:

```
~~chat result: "Sarah said in #eng: 'let's go with REST, GraphQL is overkill for our use case'"
~~email result: "Subject: API Decision — Sarah's email confirming REST approach with rationale"
~~cloud storage result: "API Design Doc v3 — updated section 2 to reflect REST decision"
~~project tracker result: "Task: Finalize API approach — marked complete by Sarah"
```

Several of the skill's duplicate signals apply. Sarah appears in three results, all four refer to one decision, and the dates are adjacent days (Jan 14 and Jan 15). The skill's remaining signals are the same or very similar text and one source referencing another.

Claude is therefore told to write one narrative item, take the most complete version as its primary text, add each result's unique details and cite all the places where the information appeared. The example answer reports that the team chose REST over GraphQL, that Sarah called GraphQL overkill, that the design doc was updated and that the task is complete. It ends:

```
Sources:
- ~~chat: #engineering thread (Jan 14)
- ~~email: "API Decision" from Sarah (Jan 15)
- ~~cloud storage: "API Design Doc v3" (updated Jan 15)
- ~~project tracker: "Finalize API approach" (completed Jan 15)
```

Each line names a source type and a date. The skill's attribution rules also ask for the specific location (channel, folder or thread), the author when relevant and titles when available. A ~~chat citation notes the channel name, an ~~email citation gives subject line and sender, and a ~~cloud storage citation gives the document title.